A founder watched his coding agent finish three features correctly while he sat beside it, and he now wants to leave it running overnight with no supervision. Twilio's Michael Carpenter warns against that jump. Speaking about the Feature Factory, the development system he built with Claude Code, he said the temptation is to skip steps and go from "this works interactively" to "let it run autonomously." His reason is that each intermediate stage teaches you something about how the system fails, and that knowledge is what makes the next stage safe. Carpenter's own project began with human approval after every pipeline phase and reached unattended operation only after additions such as stall detection and sandbox mode. By his logic, the founder should loosen supervision one stage at a time and note the failures each stage reveals before moving on.